`meeting_token:read:admin:local_archiving` is a classic Zoom OAuth scope described as "View local archiving meeting token information". Its one associated API is Get a meeting's archive token for local archiving. The scope sits in the Meeting group of the classic scopes reference that ships with the Zoom plugin for Claude (`partner-built/zoom-plugin` in anthropics/knowledge-work-plugins), alongside the `meeting_token` scopes for live streaming and local recording.